**What range of values can a customer enter for an app's spend cap? Is zero allowed, and does it mean unlimited?**

Zero is allowed, and it means the opposite of unlimited. For Linked billing, the Claude API beta in which your app bills usage to a customer's Claude organization, the spend cap is the monthly limit on what your app can bill. The smallest cap is $0 USD, and it refuses every request. The Claude Console accepts whole dollars for the amount. At the upper end there's no practical maximum once your app is live; until then, other rules apply to caps. A customer who wants no app-specific limit should use **Remove cap**, after which your app uses their default cap or has no cap.